**Set `"drop_block"` once on the pruned request, or on every call after it?**

Every call, beginning with the first pruned request. When you remove screenshots from a computer use history on a model with preserved thinking, the Claude API can drop the invalidated thinking blocks. Send the `thinking-binding-controls-2026-08-01` beta header each time, along with these settings:

```json
{
  "thinking": {
    "type": "adaptive",
    "block_binding": {
      "prefix_mismatch_behavior": "drop_block"
    }
  }
}
```

A `thinking.type` of `"adaptive"` is needed, since `"drop_block"` doesn't work with `"disabled"` or `"between_tools"`. If you use either of those types on a model that accepts it, do the cleanup in your own code: strip every `thinking` and `redacted_thinking` block that follows the earliest screenshot you pruned.